**`GitHub GraphQL is not available from Claude Code sessions`**

`GitHub GraphQL is not available from Claude Code sessions` is the text of a `403` response that can appear in a Claude Code cloud session. It relates to the GitHub proxy, and it means that GitHub GraphQL can't be used from within that session. The GitHub proxy is the topic to look into when this response shows up.